To pass on lessons about leading through the shift that AI has brought to engineering roles, Anthropic invited people with experience building and scaling engineering organizations. Anthropic describes their companies as among the most influential in technology worldwide. What these guests say reflects their own opinions and does not represent Anthropic's position. They speak in the webinar series on claude.com called Guest Lecture Series: Leadership in Engineering.